**I've been on Claude Max for a while and I'd like to try building a little agent of my own. I assume I have to add a payment method on the Claude Platform before I can run anything?**

No, that step isn't needed on Max. Anthropic announced on October 7, 2026 that the Max, Ultra, and Team plans include monthly API credits for the Claude Platform, and those credits let subscribers run apps and agents of their own without adding a payment method. The required step is claiming the credits, which is done by linking a Claude Console organization. On Max that happens in Settings > Billing, and the plan's credit is $100 a month.